**Q: I'm writing a helper for Anthropic's TypeScript SDK that depends on a beta API. I figured I'd just document that callers have to pass the beta flag themselves. That's the convention, right?**

No, the convention runs the other way. Under the rules the Claude SDKs share, recorded in the CLAUDE.md contributor file of anthropics/anthropic-sdk-typescript, a method for a beta API adds that API's `anthropic-beta` header value by default. The value is joined with whatever betas the caller supplied, since `anthropic-beta` is a comma-joined list. A helper that needs a beta adds it in the same way and doesn't ask the caller to add it. Your helper should include the beta value itself and keep the caller's betas alongside it.